When a Claude Enterprise Compliance API session record shows `cowork_remote`, `claude_tag`, or `claude_projects` as its `product_surface` and an ID beginning `cse_`, it came from the remote session endpoints. A record showing `cowork`, `claude_code`, `claude_science`, `claude_in_chrome`, or anything beginning `office_agents`, with an ID beginning `clls_`, came from the local session endpoints, which cover sessions on users' machines. Of these, Cowork, Claude Code, and Claude for Microsoft 365 have stable coverage; the other products are covered in beta.